**Sensitivity label blocking after a plan or HIPAA change**

Sensitivity label blocking lets Owners and Primary Owners pick Microsoft Purview labels whose content Claude won't work with in the Microsoft 365 connector and in Claude for Excel, PowerPoint, Word, and Outlook. It is in beta for Enterprise plans, and it stops being available if the organization moves off the Enterprise plan or enables HIPAA. From then on, no new labels can be added, and labels already on the list may not be blocked. Removing labels from the list is still possible.